**Q: How do I detect that a Claude Code subagent changed models partway through its run?**

Check for `modelsUsed` in the `tool_response` that a `PostToolUse` hook on the `Agent` tool receives when a foreground subagent completes. This array is set only when the model was swapped mid-run, so its presence signals a swap, and a run that stayed on one model doesn't include it. It lists the models in the order they were used, with consecutive repeats collapsed into one entry:

```json
{
  "resolvedModel": "claude-sonnet-4-5",
  "modelsUsed": ["claude-sonnet-4-5", "claude-haiku-4-5"]
}
```

Here the subagent started on `claude-sonnet-4-5`, which `resolvedModel` also reports on a `completed` response, and then moved to `claude-haiku-4-5`.